**`remote-settings.json` and launch-flag files in Claude Code**

`remote-settings.json` is the stored copy of an organization's server-managed settings, kept in `~/.claude` or the directory `CLAUDE_CONFIG_DIR` points to. Claude Code treats it as a protected file, together with the signature, sync, and consent files it keeps alongside. A file passed to `--settings`, `--mcp-config`, or `--agents` when the session started is protected too. Writes to any of these follow the permission mode's protected-path rule, such as a prompt in `acceptEdits` or a denial in `dontAsk`.